A product manager messages the company's in-house lawyer on Slack: "Is it okay if we do this?" The lawyer gets questions like that all week and also worries about launches slipping out before anyone in legal has looked at them.

Anthropic's Claude for Legal repository (anthropics/claude-for-legal) covers both worries in its `product-legal` plugin. The "Is this a problem?" Triage agent gives a fast answer to the quick Slack question by pattern-matching the lawyer's own calibration. It runs with one command:

```
/product-legal:is-this-a-problem
```

For the second worry, the same plugin has Launch Watcher. It has no command, because it is a scheduled agent: it watches the launch tracker for upcoming launches that need legal review. Both produce drafts for attorney review, not legal advice, so the lawyer checks the answer before replying.